`_secure_fs.py` is the file that file I/O in tools must go through in Anthropic's Python SDK, according to the CLAUDE.md guide in anthropics/anthropic-sdk-python. It is one of three rules listed under the mistake "Careless file I/O in tools". The other two are to read and write exact bytes and, in async paths, to move blocking work to a thread with `run_sync`.